**Briefing for contracts teams: where saas-msa-review relies on you**

The saas-msa-review skill reviews SaaS subscription agreements as part of the commercial-legal plugin in Anthropic's claude-for-legal repository. At four points its instructions to Claude depend on something that people have written or must decide.

**Your negotiating priorities.** The team's playbook lives in `~/.claude/plugins/config/claude-for-legal/commercial-legal/CLAUDE.md`. Its `SaaS positions` section should say which terms the team always pushes on, which it contests only for material deals, and which it lets slide. A playbook that lacks these distinctions should prompt a question, because the skill tells Claude to ask in that case.

**Your red lines.** The same file holds the team's "never accept" or escalation-trigger list. When any SaaS-specific check hits that list, a separate skill, escalation-flagger, routes the issue.

**Missing renewal data.** The review prepares a record for the renewal-tracker skill's register. A field that neither the contract nor the context settles is to be left out, with a note naming the missing fields so that someone can complete them. Expect `clm_id`, `annual_value` and `business_owner` to be the likely ones, since the skill singles them out as needing human input.

**The final choice.** Each review is to end with a next-steps decision tree, following the `## Outputs` section of CLAUDE.md. Five default branches exist: draft the X, escalate, get more facts, watch and wait, and something else. The skill calls them "a starting point, not a lock-in," and Claude is told to customize the options to what the review just produced. In the skill's words, "The tree is the output; the lawyer picks."